**Java SDK, Claude Managed Agents, `limited` environment. Added GitHub's MCP server to the agent and sessions now 400. Which settings fix it?**

Either of two settings does. With a `limited` environment, the Managed Agents beta checks each MCP server the agent declares, and session creation fails with a 400 error if the server's host is missing from `allowed_hosts`. In Java that list is `allowedHosts` (PHP uses the same spelling; C# and Go use `AllowedHosts`). The first fix is to add the host from the GitHub server URL, `https://api.githubcopilot.com/mcp/`. The second is to turn the check off by setting `allow_mcp_servers` to `true` in the environment's networking. Java calls that setting `allowMcpServers`, PHP `allowMCPServers`, C# `AllowMcpServers` and Go `AllowMCPServers`.